**Self-hosted, `claude -p` and Agent SDK sessions: startup and sandbox settings**

Self-hosted sessions, `claude -p` sessions and Agent SDK sessions received a breaking change in Claude Code 2.1.359 on January 5, 2027. When a settings file turns on the sandbox, some mistakes in that file became enough to stop these sessions from starting. The change covered some mistakes, not every mistake. The remedy has two steps, taken in order: fix the settings file, then restart any runners.